Requests to an airline-trivia and flight-enthusiast chat land on any of several interchangeable servers. Its developer is adding automatic summaries for long threads and goes looking for a summary identifier to save and look up later.

Threshold compaction on the Claude Messages API works without one. Its server-side results are returned and round-tripped statelessly through the API response: the summary comes back as a `compaction` block, and the app sends that block again by appending the response to its messages. Whichever server holds the message history can make the next call. In Python:

```python
messages.append({"role": "assistant", "content": response.content})
```

The feature is in beta, enabled by the `compact_20260112` edit and the `compact-2026-01-12` header. It is eligible for zero data retention (ZDR), with restrictions that apply to Covered Models.